`previous_installation_preference` is an optional, nullable string on the `plugin_installation_preference_updated` activity in Anthropic's Compliance API (`GET /v1/compliance/activities`). It holds the plugin's installation preference as it stood before the org admin's change, taken at the same level as the change, either organization or group. When no preference had been set at that level before, the field is absent.